**Q: Dose justification sits under Study Design in the clinical-trial-protocol skill's outline, and screen failures under Study Population. Have I got that right?**

Yes, both placements are correct. The table of contents in this skill from Anthropic's anthropics/healthcare repository gives Section 4 (Study Design) four subsections: 4.1 Overall Design, 4.2 Scientific Rationale for Study Design, 4.3 Justification for Dose and 4.4 End of Study Definition.

Section 5 (Study Population) has five: 5.1 Inclusion Criteria, 5.2 Exclusion Criteria, 5.3 Lifestyle Considerations, 5.4 Screen Failures and 5.5 Strategies for Recruitment and Retention. Both sections fall within Sections 1-6, which the skill's protocol foundation step (Step 2) generates.